**Finding out how much tool-result clearing freed**

To learn whether tool-result clearing ran on a given turn, how many old tool results it removed and how many tokens that saved, inspect the Claude API response itself. The count of cleared results is `cleared_tool_uses` and the freed tokens are `cleared_input_tokens`. The Python agent loop in the Claude Cookbook's context engineering notebook fetches both with a `None` fallback before logging the event. They appear on the edits listed in `response.context_management.applied_edits`.

```python
cm = getattr(response, "context_management", None)
if cm is not None and getattr(cm, "applied_edits", None):
    for edit in cm.applied_edits:
        events.append({
            "turn": turn,
            "kind": "clearing",
            "cleared_tool_uses": getattr(edit, "cleared_tool_uses", None),
            "cleared_input_tokens": getattr(edit, "cleared_input_tokens", None),
        })
```